Questions left open during an upgrade to a model like Claude Mythos 5.2 or Claude Haiku 5.5 can be sorted by type, and Claude Platform has a place for each type. A need for detailed specifications leads to the API overview. Wanting performance comparisons leads to the Models overview. Checking for API updates leads to the Claude Platform release notes. Any issue encountered during the migration can be taken to support.